**Questions and Answers on Financial, Legal and Operational Findings in dd-checklist**

*What is dd-checklist?*
It is a due diligence checklist skill for Claude in the private-equity plugin of Anthropic's anthropics/financial-services repository.

*What does it mean by QoE?*
QoE is quality of earnings, the first Financial item, and it concerns revenue and EBITDA adjustments.

*What else falls under Financial?*
Two items are framed as contrasts: working capital is analyzed as normalized vs. actual, and capital expenditure as maintenance vs. growth. The others are debt and debt-like items, tax structure and exposure, audit history and accounting policies, and pro forma adjustments (run-rate, synergies).

*Where would a pending lawsuit be examined?*
It belongs in Legal, under litigation history and pending claims. Legal also takes in corporate structure and org chart, material customer, supplier and partnership contracts, IP portfolio and protection, regulatory compliance, and employment agreements and non-competes.

*Where would dependence on one vendor be examined?*
Operational diligence includes supply chain and vendor dependencies. Its remaining items are management team assessment, organizational structure and key person risk, IT systems and infrastructure, facilities and real estate, and insurance coverage.

*What happens when one of these reviews turns up a problem?*
The skill tells Claude to keep a running list of red flags. Each entry has five parts: what was found, which workstream, severity, the mitigant or path to resolution, and the impact on valuation or deal terms.

*How is severity graded?*
Three levels exist: deal-breaker, significant and manageable.